**Decision guide: what to do about a Zoom Meeting SDK network or server error**

The general network and server error codes of the Zoom Meeting SDK can be sorted by the action each one needs. The remedies below come from the Windows troubleshooting guide (SDK v6.7.2.26830) in the partner-built Zoom plugin, part of `anthropics/knowledge-work-plugins`.

**Wait or slow down.** Retry later after 5003, which means no response from the server in 30 seconds, and after 103008, which means the server is too busy. Reduce request frequency after 103037, too many pending requests.

**Inspect the machine or the request.** Code 5 is a failure to create a data connection, so check the network connection. Code 5004 is a DNS resolve failure, so check the network adaptor. Code 15 means the create meeting command failed to send, which points to the HTTP request configuration.

**Correct the meeting details.** Verify the meeting number for 102006, where the conference does not exist. Use a different meeting number for 102004/103001, where the conference already exists. Verify the recurrence for 4502, an invalid recurring meeting that has no occurrence.

**Verify what the account supports.** Error 103024 means the account lacks support for the requested feature, and 103025 means it does not support call out.

**Ask someone else.** The host can unlock a locked conference (102015/103011). Sales is the contact for more attendees when the attendee limit is reached (102010/103006). Support handles an account in the blacklist (103039) and a restricted account (102016/103014).